The new version of projects in Claude, which is in beta, is not included in Claude Enterprise audit log exports. Changes to the setting for the new version are left out of those exports as well. The Compliance API activity feed does record projects on the new version, and it logs them under the same events that it uses for classic projects.